**Q: The agent in Deal Desk stopped and is showing Allow / Deny buttons. What's going on, and how do I make the buttons work?**

The agent tried to use a gated tool. In the Deal Desk workshop app for Claude Managed Agents, any tool whose permission policy is `always_ask` pauses the run and surfaces Allow / Deny buttons so a person can decide. The buttons work once you finish TODO 6 in `app/api/confirm/[id]/route.ts`. That handler uses the same method as chat messages, `client.beta.sessions.events.send()`, but the event it sends is a `user.tool_confirmation`. Sending that event resolves the pending tool call that paused the run.